A slide deck generator has Claude pass long speaker notes to a tool. A watchdog in the app assumes that a quiet connection is a dead one, and it keeps cancelling requests just before a burst of data would have arrived.

The pauses come from the default behavior of the Claude Messages API when it streams tool calls. The API buffers each key and value of the tool's `input` until that pair is complete. It then emits the pair as multiple `content_block_delta` events carrying chunked partial JSON. While the model is generating a value, there might be a delay between events.

The watchdog should allow for such gaps whenever tools are in the request. If the app needs parameter values sooner, tool use supports fine-grained streaming, which is enabled on individual tools with `eager_input_streaming`.